Hannah, a chief of staff at a logistics firm, needs each department's resourcing review to follow the same layout so leadership can compare them. She asks what structure such a document should have.

The capacity-plan skill in Anthropic's Operations plugin supplies a markdown output template. It opens with a header that gives the team or project, the period and the team size:

```markdown
## Capacity Plan: [Team/Project]
**Period:** [Date range] | **Team Size:** [X]
```

Six sections follow in order: Current Utilization, Capacity Summary, Upcoming Demand, Bottlenecks, Recommendations and Scenarios. If each department head runs `/capacity-plan` for their own team, the template gives them all that header and those six sections, moving from present workload through future demand to suggested actions.